Kenji has his Zoom bot compiling inside a container and now wants a second, final image that runs it. His question is which files have to come across from the compile step and where they belong.

In the multi-stage Docker pattern for Meeting SDK Linux bots from the partner-built Zoom plugin (anthropics/knowledge-work-plugins), the runtime stage starts again from `ubuntu:22.04` and takes two things from the earlier stage named `builder`:

```dockerfile
FROM ubuntu:22.04
COPY --from=builder /app/build/meetingBot /usr/local/bin/
COPY --from=builder /tmp/lib*.so /usr/local/lib/
```

The compiled bot binary, called `meetingBot` in the example, lands in `/usr/local/bin/`. The SDK's shared libraries, matched by `lib*.so` in the `/tmp` folder where the archive was unpacked, go to `/usr/local/lib/`. The image then launches with `CMD ["meetingBot"]`.